**Limiting what artifacts can use in Claude Desktop on 3P**

Claude, connectors, devices and embedded videos are each permitted in artifacts by their own setting in Claude Desktop on 3P (third-party deployments). Device use by artifacts is controlled with `artifactsDeviceAccessEnabled`. Embedded videos depend on `artifactsEmbeddedVideosEnabled`, artifact connectors on `artifactsConnectorsEnabled`, and Claude in artifacts on `artifactsClaudeEnabled`. All four are Capabilities keys that work with the Admin Console, alongside an MDM profile, the local configuration file or a bootstrap server unless a key's label says otherwise.